`$.turn.step` fires one model request in a Claude Code mod test and runs the mod's `turn.step` hook. It hands back a stream, and the result is available only after the test reads that stream until `done` is `true`. The final `step.value` is whatever object the `turn.step` stub (the test's stand-in for Claude Code's answer) returned, once the mod's hook has had its chance to modify it.

```typescript
const stream = $.turn.step({ turnId: 't', index: 0, model: 'claude-test', messageCount: 1 })
let step = await stream.next()
while (step.done !== true) step = await stream.next()
const result = step.value
```